The pinning guarantee of a Claude model ID applies to the model itself: its weights stay fixed for the lifetime of the ID. It stops short of promising identical behavior forever. Around the model sits serving infrastructure, including the request router, safety classifiers and sampling logic, and these components can change over time. Occasionally such an update produces minor observable differences, even though an ID like `claude-opus-4-7` (Claude Opus 4.7) and its weights are unchanged.